Whole novels go into a manuscript-feedback tool for authors, so a single prompt can reach 250,000 tokens. The developer building the cost estimator has left a placeholder for a separate "very long prompt" price on quick replies and needs to know what belongs there.

Fast mode (`speed: "fast"`) is priced at a multiplier on standard rates across the full context window, and that includes requests over 200k input tokens. On Claude Opus 5.5 the fast price is $8 USD per million input tokens and $40 USD per million output tokens, so 250,000 input tokens cost $2.00 and a 5,000-token critique costs $0.20.

The estimator still needs two adjustments. Prompt caching multipliers and the data residency multiplier apply on top of fast mode prices. On Claude Models on Google Cloud (Google managed), Google Cloud sets fast mode prices instead.